The `name` field in a Claude Code `sandbox.credentials.envVars` entry identifies the environment variable to deny or mask for sandboxed commands. It must begin with a letter or an underscore, and it may contain only letters, digits and underscores, as `NPM_TOKEN` and `DATABASE_URL` do. A related rule covers the optional mask fields, such as `extract` and `injectHosts`: Claude Code accepts them on an entry whose `mode` is `"deny"`, but it ignores them there.